A JWT can satisfy every matcher on its federation rule and still fail to become a Claude API access token. One cause is a target service account that was never added to the workspace the token is scoped to. Only the default workspace includes all service accounts from the start. For any other workspace, add the service account as a member before using Workload Identity Federation there. Service account keys scoped to the organization depend on that same workspace membership.